**Paired types in the beta Workspaces API: a comparison**

Several types in the Claude platform's beta Workspaces API come in pairs with similar names. The table sets three of those pairs side by side.

| First type | Second type | How they differ |
|---|---|---|
| `BetaWorkspaceRole` | `BetaNoBillingWorkspaceRole` | Five values against four |
| `BetaAnthropicHumanReview` | `BetaAnthropicHumanReviewParam` | Same `type` values, different descriptions |
| `BetaStorageMember` | `BetaStorageMemberParam` | Three alternatives each, with different type names |

**Roles.** `BetaWorkspaceRole` is one of `"workspace_admin"`, `"workspace_billing"`, `"workspace_developer"`, `"workspace_restricted_developer"` or `"workspace_user"`. Removing `"workspace_billing"` from that list gives `BetaNoBillingWorkspaceRole`, whose values are `"workspace_admin"`, `"workspace_developer"`, `"workspace_restricted_developer"` and `"workspace_user"`.

**Human review.** Both members of this pair are objects with a `type` that is either `"disabled"` or `"enabled"`. `BetaAnthropicHumanReview` is the Workspace's human review setting. `BetaAnthropicHumanReviewParam` says whether Anthropic's human review applies to the Workspace's inference data. An object of either type can look like this:

```json
{ "type": "enabled" }
```

**Storage.** Each storage type is a union, meaning that a value takes the form of one of several listed types. For `BetaStorageMember` the alternatives are `BetaInternalStorage`, `BetaExternalStorageMember` and `BetaNoStorage`. For `BetaStorageMemberParam` each alternative carries a `Param` suffix: `BetaInternalStorageParam`, `BetaExternalStorageMemberParam` and `BetaNoStorageParam`.